**Why a skill became active for a member who never enabled it**

Sharing an eligible Claude skill with a member, either with them personally or with a group they belong to, can switch the skill on for them without their action. In the Claude Compliance API feed (`GET /v1/compliance/activities`), the resulting record holds the recipient in `user_id` and the cause in `trigger`, a required field set to "share" or "unspecified". This record is the `ClaudeSkillAutoEnabled` object, with type `claude_skill_auto_enabled`.